**Q: I added `~/work` to `allowWrite` in my Claude Code sandbox settings, double-checked the spelling, and Claude's commands still can't write there. Any idea what I'm missing?**

Check whether the path to your home directory goes through a symlink. If it does, commands under Bash sandboxing can't write to the `~/` paths you allowed, whether you allowed them with `allowWrite`, `permissions.additionalDirectories`, or an `Edit` rule.

On Claude Code v2.1.341 or later, the CLI flags this with a warning:

```
Sandboxed commands can't write through your symlinked home folder
```

Run `/status` in a CLI session to list the affected paths. The remedy is to keep your `~/` entries and add their real paths beside them, updating the deny entries before the allowed paths.